"We have no cluster, just a spare machine in the cellar," says the developer of a winery's barrel-tracking assistant, who worries that reaching the private barrel database from Claude requires Kubernetes. It does not. MCP tunnels, a research-preview feature of Claude Platform that carries traffic to MCP servers in a private network, rely on a tunnel stack that runs inside that network, and the stack deploys in two ways.

Docker Compose runs it on a single host, which suits the cellar machine. Helm runs it on a Kubernetes cluster, which would suit the winery if it moved to one later. The choice does not restrict credential handling. Compose and Helm each support the programmatic-access flow, where the stack fetches the tunnel token and registers a CA certificate automatically, and the manual flow, where the developer supplies the token and certificates.